To fill a model picker in an application built on Claude Platform on AWS, the backend calls `GET /v1/models`, and the IAM action that request needs is `ListModels`. Retrieving a single entry through `GET /v1/models/{id}` is a second permission, `GetModel`. A backend that makes both calls needs both actions, each prefixed with `aws-external-anthropic`. CloudTrail files these model reads under Data events, meaning high-volume, data-plane operations.